**Questions and answers: skills in the "[Retiring] Intuit QuickBooks" plugin**

*How many skills does the plugin include?*
Six. The Claude marketplace listing for "[Retiring] Intuit QuickBooks" names `analyze-payroll-cost`, `business-health-check`, `chase-overdue-invoices`, `email-to-estimate-invoice`, `industry-benchmark` and `lending`. Each is a named capability that comes with the plugin.

*Which one handles payroll, and what does it look at?*
Payroll falls to `analyze-payroll-cost`. It analyzes QuickBooks Payroll cost and how payroll spend has changed, and looks at top-paid employees and pay item drivers. It also deals with practical payroll cost-control ideas. Its inputs are connected records, including payroll run, employee, payslip and paycheck data.

*Which one handles financing?*
The `lending` skill is about QuickBooks Capital, described as small-business financing. Four offerings are in its scope: QuickBooks Term Loan, Line of Credit, Intuit Business Credit Card and the QuickBooks Business Loan Marketplace.

*Who issues the Intuit Business Credit Card?*
According to the `lending` skill's description, WebBank issues it.

*Can the connector still retrieve payroll and loan information?*
Yes, until it retires. Payroll and loan details are among the things users can still get through it, alongside reports, bills and customers.

*How long will the connector be around?*
It leaves the directory on Dec 22, 2026, and it stops working in January 2027.